**Do `.claude/commands/` files still work in Claude Code?**

Files that a project keeps in `.claude/commands/` continue to work in Claude Code. What has changed is the name of the feature they belong to. It used to be called custom commands and is now called skills. Skills are one of Claude Code's extension points, alongside hooks and MCP. A team with an existing `.claude/commands/` folder can keep using those files under the new terminology.